The settings object is the value stored next to an extension identifier in the `extensions` capabilities map of Model Context Protocol (MCP) revision `2026-07-28`. Every extension specifies the schema of its own settings object. An empty object is a valid value and signals that the extension is supported with no additional settings, as in this entry for the Tasks extension:

```json
{
  "extensions": {
    "io.modelcontextprotocol/tasks": {}
  }
}
```